**When the contract can't be found in Gmail**

A user may have no Gmail connection, or the search for a contract attachment may come back with no match. Claude is then directed to say so and ask for the document another way: "I didn't find a recent contract attachment in Gmail — can you forward it or attach the file directly?" That line appears under the heading "Fallback" in `gmail-fetch.md`, a reference file of the contract-review skill in Anthropic's Small Business plugin.